A language-learning app opens a practice room the moment a learner taps a topic. The developer expected the AI conversation partner to be busy right away, but the new session just sits there with nothing happening.

This is how Claude Managed Agents behaves when a session, meaning one stateful interaction with a pre-created agent, is created without `initial_events`. The session is registered with the status `idle` and no work begins. Its sandbox, where the agent's tools execute, is provisioned when the session first needs it. Sending an empty list changes nothing, because it counts as leaving the field out.

```python
session = client.beta.sessions.create(
    agent=AGENT_ID,
    environment_id=ENVIRONMENT_ID,
    initial_events=[],  # equivalent to omitting the field
)
```

With this Python SDK call, the room waits for the learner's first `user.message`. To have the agent start immediately, the developer passes a non-empty `initial_events` array.